Two kinds of traffic share one Claude Console organization at a ticketing startup: a venue-finder that concertgoers use and a test-writing helper for the engineers. The enrollment question about use allows one answer, and the developer is tempted to pick whichever sends more requests.

For Enterprise Frontier Safeguards (EFS), in beta on Claude Platform, volume isn't the rule. An organization with both uses chooses **Customer use** in the Verification Portal. The portal can then create a separate **Internal use** organization or link an existing one, and the startup moves the test-writing traffic there.

Whether created or linked, the two organizations end up linked, and that link can't be undone. Choosing **Customer use** also ends access that's only for internal use and can block some requests.